A language school's enrollment bot can reach the class-roster service, but it is turned away at the door, and the developer wants a short list of suspects. The bot runs on Claude Managed Agents (beta) with the roster connected as a Model Context Protocol (MCP) server. Its `session.error` event shows `mcp_authentication_failed_error`, which covers three cases:

1. The server rejected the credential supplied from the vault, the registered credential collection attached to the session through `vault_ids`.
2. The server required authentication and no matching credential was configured. Matching compares the credential's `mcp_server_url` with the agent's declared `url`.
3. An OAuth token refresh failed.

None of these stops the session from starting, since session creation does not validate credentials. The session remains usable without the roster tools while the developer works through the list.